# Safety Briefing: Keeping the Ralph Loop Plugin from Running Forever

The Ralph Loop plugin re-sends one prompt to Claude Code until the task completes. A loop is started with:

```bash
/ralph-loop "<prompt>" --max-iterations <n> --completion-promise "<text>"
```

**The default has no limit.** `--max-iterations <n>` stops the loop after N iterations, but its default is unlimited. The plugin's README advises always setting it as a safety net against infinite loops on impossible tasks:

```bash
/ralph-loop "Try to implement feature X" --max-iterations 20
```

**The completion promise is not the main safeguard.** `--completion-promise <text>` sets the phrase that signals completion, and it is compared by exact string matching. Multiple completion conditions, like "SUCCESS" versus "BLOCKED", are therefore not possible. The README's instruction is always to treat `--max-iterations` as the primary safety mechanism.

**The prompt should cover getting stuck.** As part of its "escape hatches" advice, the README suggests an instruction for the case where the work is not complete after 15 iterations. The agent is told to document what is blocking progress, list what was attempted and suggest alternative approaches.

**A manual stop exists.** Running `/cancel-ralph` cancels the active loop.

**Some tasks do not belong in a loop.** The README says Ralph is not good for tasks with unclear success criteria, tasks requiring human judgment or design decisions, one-shot operations or production debugging, where targeted debugging should be used. It recommends Ralph for well-defined tasks with clear success criteria, iterative work such as getting tests to pass, greenfield projects where the user can walk away, and tasks verified automatically by tests or linters.